Anselm manages the network of a university that numbers its internal machines from public IPv4 space it owns. When researchers try to sign in to Claude Code through the campus service, the address is refused as public even though the internet can't reach it.

Claude Code has a second way to accept a Claude apps gateway's address, the declared block. When an internal network uses public IPv4 space that the organization owns, the administrator lists that block in the `gatewayInternalNetworks` managed setting.

The condition applies to both ends: the gateway and the user's machine must each be in that block. Anselm should confirm that one block covers the gateway and the researchers' workstations. If no single block contains both, he gives the Claude apps gateway a private address instead, behind an internal load balancer or VPN.